A product designer has a polished slide deck from a promoter offering Anthropic stock. Her checking so far consists of reading the promoter's website and talking to two references whom the promoter supplied. Everything she has seen came from the person who wants her money.

Anthropic strongly encourages two steps before investing in any opportunity that claims to offer Anthropic stock. One is to verify the legitimacy of the offering through official regulatory databases. The other is to seek independent legal and financial advice. The designer's homework covers neither, since the promoter's site is not a regulatory database and handpicked references are not independent advisers. She should complete both steps before committing funds. Anthropic's own published warning about stock scams is general information and does not constitute legal or financial advice.